**I remember that plain-text `claude -p` only prints the final turn when background work triggers extra turns. Still true?**

That was the behavior before Claude Code v2.1.295, when the default `text` output showed only the last turn's result. From v2.1.295 on, a `claude -p` run using `text` output prints each turn's result, including the answers from turns before background work started another one.

The `json` output format works differently: its `result` field contains only the last turn's text, and on v2.1.353 or later the earlier answers are listed in the `earlier_results` array.